Brex decided to rebuild its platform with AI at the core instead of adding AI features to existing workflows. In Anthropic's case study on Brex's use of Claude, Engineering Manager Tim Foster said the team looked at every touchpoint: the employee submitting expenses, the manager approving them, the finance team auditing them, and overall process optimization.